# Three ways a Claude Code self-hosted runner exits

A self-hosted environment runs Claude Code cloud sessions on runners that an organization deploys inside its own network. The feature is in public beta on Team and Enterprise plans. Runner processes exit as part of ordinary operation, and the right response depends on the kind of exit.

**Normal exit.** The runner finished its sessions and drained, reached its retire time, or was told to stop. Nothing is wrong, but the environment has lost capacity, and a restart gives it back.

**Failed start.** The runner cannot start with the configuration or the host that it was given. It exits seconds after it starts and repeats the same exit on every attempt. Faster restarts change nothing, because a person has to read the runner's output and fix the cause.

**Lost contact.** A runner that cannot reach Anthropic for longer than its lease, for example while its host sleeps, can be removed from the environment. Once a removed runner reconnects, it exits. Its log can show a `[runner:fatal]` line that contains `runner record gone server-side` or, after a longer outage, `poll auth failed`. The runner never registers again by itself, so it needs a restart.

The supervisor, meaning whatever program restarts the runner process, covers these cases with three behaviors. It restarts the runner whenever it exits, it waits longer between restarts when the runner keeps exiting right after it starts, and it tells someone when that pattern continues. In production, each restart should put the runner on a fresh disk, in a new container or VM.

On-demand runners are the exception to all of this. The work order of an on-demand runner is single-use, so it must not be restarted after it exits.